The figure of 128K output tokens given for Claude Fable 5.2, Opus 5.6, Sonnet 5.6 and Haiku 5.5 describes synchronous Messages API calls. Going beyond it, as far as 300k tokens, takes three things together. The request goes through the Message Batches API. The model is one of Claude Opus 5.5, Opus 5, Opus 4.8, Opus 4.7, Opus 4.6, Sonnet 5.5, Sonnet 5, Sonnet 4.6 or Haiku 5.5. And the request carries the beta header `output-300k-2026-03-24`.